**Caching short prompts after a move to Claude Sonnet 5.6**

A 700-token prompt is too short for prompt caching on Claude Haiku 4.5, which needs 4,096 tokens. It also falls below the 1,024 tokens needed on Claude Sonnet 4, Claude Sonnet 4.5, Claude Sonnet 4.6 and Claude Sonnet 5. Claude Sonnet 5.6 can cache a prompt of that length, since its threshold is only 512 tokens. That threshold is called the minimum cacheable prompt.